Most creation on Runway, the platform that more than 70M people use to make video, images and audio, now takes place in a single product. That same product is also the place where people new to Runway land. According to Anthropic's case study "How Runway is directing 60+ media models from one brief with Claude," the product in both roles is Runway Agent, the company's Claude-powered agent for turning a creative brief into finished media.